An operator who manages their own Kubernetes cluster and has never deployed SPIRE can still authenticate workloads to the Claude API by federation. SPIRE issues JWT-SVIDs, which are signed JSON Web Tokens holding a workload's SPIFFE identity, so without it those tokens are not being issued by SPIRE in that cluster. The cluster's own tokens fill the role instead. On Claude Platform, Workload Identity Federation (WIF) takes the projected service account tokens of self-managed Kubernetes clusters as the workload's proof of identity, and this setup is called WIF with Kubernetes.